**Can I loop over `response.content` and print `.text` on every item when Claude is thinking?**

Check each block's type first. A Claude API response with thinking mixes block types in `response.content`. Blocks whose `type` is `"thinking"` hold their content in `block.thinking`, and blocks whose `type` is `"text"` hold the reply in `block.text`. In Python, branch on `block.type`:

```python
for block in response.content:
    if block.type == "thinking":
        print(f"Thinking: {block.thinking}")
    elif block.type == "text":
        print(f"Response: {block.text}")
```

On Fable 5/5.1/5.2, Mythos 5/5.1/5.2, Opus 4.7+ and Sonnet 5+, the thinking text is empty by default. Request `thinking={"type": "adaptive", "display": "summarized"}` to fill it.